On her Mac, a teacher-turned-developer is prototyping a quiz generator that calls Claude through her school's AWS account. Her Python came from Homebrew, and the very first install command stops with a message containing `externally-managed-environment`.

She was installing the Python SDK client for Claude Platform on AWS, which is in beta. On macOS with Homebrew Python, or in other externally managed Python environments, `pip install` can fail with this PEP 668 error. The fix is to create and activate a virtual environment, a project-local Python setup, before running the install:

```bash
python3 -m venv .venv && source .venv/bin/activate
pip install -U "anthropic[aws]"
```

The first line creates the environment in a `.venv` folder and activates it, and the second installs the `anthropic` package with its `aws` extra there. Her quiz script, run in that environment, can then import the client with `from anthropic import AnthropicAWS`.